Aiko's first call to Claude from her Python script succeeded, but printing the result filled her terminal with nested data. She is building a newsletter tool and needs only the sentence the model wrote.

The `converse` method of the boto3 client for Amazon Bedrock returns a lot of metadata around the answer, so the text has to be pulled out by walking the structure:

```python
import boto3

client = boto3.client("bedrock-runtime", region_name="us-west-2")
response = client.converse(
    modelId="us.anthropic.claude-haiku-4-5-20251001-v1:0",
    messages=[{"role": "user", "content": [{"text": "What's 1+1?"}]}]
)

text = response["output"]["message"]["content"][0]["text"]
```

The path enters `output`, then `message`, which holds the assistant message the model produced. Its `content` is a list, so `[0]` selects the first block and `"text"` gives the words. The ID in the example is the inference profile for Claude Haiku 4.5. Aiko can pass `text` on to her newsletter code.